### Putting a person's decision between the request and the tool

Suppose an agent in Claude Managed Agents wants to run your deployment tool and the call is marked `"ask"`. The Python client shows the tool's name and input to whoever decides, stores the yes or no, and reports it in a confirmation event either way. Running the tool and sending its result happen only after a yes. In this simple pattern, an interrupt that closes the call while someone is deciding does not stop the tool from running. The decision step is a function you implement, here named `approved_by_user`.

```python
approved = approved_by_user(event.name, event.input)
confirmation = {
    "type": "user.tool_confirmation",
    "tool_use_id": event.id,
    "result": "allow" if approved else "deny",
}
```